**My script expects `chat_cowork_unified_metrics` on every plugin usage row and crashed because the key was missing. Isn't it always there like `cowork_metrics`?**

It isn't. In the Claude API's Get Plugin Usage response (`/v1/organizations/analytics/plugins`), `chat_cowork_unified_metrics` is optional and is left out entirely where Chat and Cowork unified is not available. Chat and Cowork unified means Cowork's features inside claude.ai chat.

When the object is present, its `distinct_session_plugin_used_count` is the same measure as `cowork_metrics.distinct_session_plugin_used_count` (distinct sessions in which the plugin was invoked), applied to plugin use recorded while members had Chat and Cowork unified turned on. That count can be null on aggregated rows, or in date-range mode, where it cannot be computed. Have the script tolerate a missing object, a null object and a null count.